A solo in-house lawyer at a regional furniture maker opens an envelope from a supplier's law firm insisting on payment. She has a dozen other disputes open and needs to know how serious this one is and what to do next.

The demand-received skill in the litigation-legal (Litigation Counsel) plugin, part of Anthropic's claude-for-legal GitHub repository, is written for this job. It triages an inbound demand letter in a fixed order. Claude is told to extract the letter's fields, cross-check them against the company's portfolio of matters, assess merit, and present response options with a recommendation. If escalation is warranted, the skill hands off to `matter-intake` to open a matter or to `demand-intake` to prepare a counter-demand. As with every output of the plugin, the triage is a draft for attorney review, and the lawyer makes the decision.